Tomasz is winding down a trial of activity tracking in his game studio's Claude organization. He plans to switch everything off and assumes that nothing at all will be recorded afterward.

His assumption is mostly right. Sending `state` as `disabled` to the Claude API's beta endpoint `POST /v1/organizations/compliance_settings` turns off the Compliance API and stops capturing organization activity events:

```json
{"state": {"type": "disabled"}}
```

Access Transparency events are the one exception. They are still captured while the Compliance API is disabled, and if Tomasz enables the Compliance API again later, its activity feed returns them. He should also expect that the request may be refused with HTTP 400 and `error_code` `compliance_api_in_use` when his organization has a feature that requires the Compliance API.